**Fresh tokens refused after a key change**

Mei administers her organization's identity service and switches it to a new signing key. For a few minutes afterwards, newly issued tokens bounce off the team's C# tool server with `401`, and then everything recovers. The developers have been restarting the server after each switch.

This follows from how ASP.NET Core's JWT bearer authentication refreshes keys in a Model Context Protocol (MCP) server built with the C# SDK. It fetches the signing keys again every 12 hours, or when a token arrives with an unknown key. Until that download finishes, the unknown key gets a `401`. By default, it does this no more than once every five minutes, so a new key can be refused for that long.

`RefreshInterval` in `AddJwtBearer` shortens the wait:

```csharp
.AddJwtBearer(options =>
{
    options.RefreshInterval = TimeSpan.FromSeconds(30);
})
```

A `401` remains possible while a download is still running.